**`source_type: "scim"` groups and custom roles: what the Admin API cannot change**

`source_type: "scim"` marks a Claude Enterprise group that was provisioned by an identity provider. The identity provider owns that group's name and membership, so the Admin API cannot change the group. Custom roles are the second thing in this area that the API cannot modify. They are managed in claude.ai organization settings, and the Admin API only reads them. Both limits hold even for a key with the `write:rbac_groups` scope, which otherwise allows group changes.